# Worked example: a cleared cache, then a broken settings file

Priya works in a repository whose `.claude/settings.json` lists `formatter@my-marketplace` under `enabledPlugins`. After she clears the plugin cache, the **Errors** tab of `/plugin` in Claude Code shows `Plugin "formatter" not cached at <path>`, meaning that no usable copy of the plugin was found. (Before v2.1.323, a teammate who had never installed this repository-enabled plugin could see that line too.)

**Step 1.** Because the repository's settings enable the plugin, she runs the project-scope install in her shell, from the project folder, with the key from `enabledPlugins`:

```shell
claude plugin install formatter@my-marketplace --scope project
```

**Step 2.** A warning follows the success line:

```text
⚠ /home/user/.claude/settings.json does not load (its "permissions" is not valid), so Claude Code ignores the whole file, including anything this command wrote there. Fix the file, then run this command again if its change is missing. If a newer Claude Code wrote the file, update Claude Code instead.
```

The install worked, but Claude Code disregards the named settings file entirely until its error is fixed. `claude plugin enable`, `claude plugin disable` and `claude plugin marketplace add` can print the same warning.

**Step 3.** She reads the parentheses. `its "permissions" is not valid` says that this setting holds a value Claude Code doesn't accept. Two bad values would have produced `its "permissions" and 1 other value are not valid`, and a file whose top level isn't an object, such as an array, would have produced `it is not a JSON object`.

**Step 4.** No newer Claude Code wrote the file, so she corrects the value. The install needs repeating only if its change is no longer in the file.

**Step 5.** In her session she runs `/reload-plugins`.